**Making an unlisted tool directory readable to all srt sessions on Windows**

When a tool keeps a directory somewhere the built-in list does not name, Anthropic Sandbox Runtime (Windows, alpha) can add it to the profile read grant for all sessions. The addition persists even if later runs omit it, appearing as `extraInclusions` in the grant's status, unless `replaceInclusions: true` (`--replace-includes`) turns the supplied list into the entire added list. Built-in entries cannot be removed. Supply the directory as `profileInclude: ['tools\\cargo']` at install, as `include: [...]` to `grantWindowsProfileRead()`, or on the command line, repeatably, as an absolute or profile-relative path:

```
srt-win profile grant --include <path>
```